A finance lead at a podcast-transcript service asks how many dollars each Claude model cost last month. The developer has token counts from `GET /v1/organizations/analytics/usage` and has been multiplying them by hand against rates he remembers.

The Usage and Cost Analytics API has a second endpoint that reports the money directly. He calls `GET /v1/organizations/analytics/cost` over the same date range as his usage read, with three groupings:

```
group_by[]=model
group_by[]=cost_type
group_by[]=token_type
```

Then he sums the `amount` field. That field is in cents, so a sum of 500 means $5, and reading it as dollars would overstate spend a hundredfold. The result is a dollar profile that lines up with his token profile, because both cover the same period.